`networking` is the object that accompanies `type: "cloud"` inside the `config` of a Claude Managed Agents environment. Setting its `type` to `"limited"` and both `allow_` flags to `true` gives limited networking with package managers and MCP servers permitted. The TypeScript call also takes a `name`:

```typescript
const environment = await client.beta.environments.create({
  name: "my-dev-env",
  config: {
    type: "cloud",
    networking: { type: "limited", allow_package_managers: true, allow_mcp_servers: true },
  },
});
```